**A permission prompt with nobody at the keyboard**

Every Sunday a scheduled job has Claude reorganize a radio station's playlist files while the office is empty. Partway through, a tool call stops and waits for sign-off, and the developer must decide what the code should say.

The job uses Claude Managed Agents with the `auto` permission policy, set in Python as `"permission_policy": {"type": "auto"}` on the `agent_toolset_20260401` toolset. Under that policy a tool call can pause for approval, and the application's event-streaming loop supplies the answer.

For a run that nobody is watching, the answer is `deny`. The tempting shortcut is a loop that replies `allow` to each paused call so the job keeps moving, and that is never the right handling. The Sunday job's loop should therefore treat every approval pause as a `deny`.